**Q: I've been hunting through workspace settings in the Claude Console and can't find where to add a customer's EFS bucket. Wrong place?**

Look at the organization level. Open the Data retention page at https://platform.claude.com/data-controls/retention, make sure **Organization** is selected at the top, and follow **Connect storage** under **Storage destinations**. Because this Enterprise Frontier Safeguards (EFS) bucket belongs to a customer, select **Use this storage destination exclusively for one of your customers** in the dialog box, then select their user profile. Do it there, as the profile can't be added later. You need the Organization Admin role.